Shelf cards at a cheese counter are typed by hand, and the owner's son wants his Ruby stock script to ask for one tasting description at a time. That is a single-turn request to the Claude API: one user message goes out and one reply comes back. In the Anthropic Ruby SDK he creates a client with `Anthropic::Client.new` and calls `client.messages.create` with three keyword arguments.

```ruby
require "anthropic"

client = Anthropic::Client.new

message = client.messages.create(
  model: Anthropic::Model::CLAUDE_OPUS_5_6,
  max_tokens: 1000,
  messages: [
    {role: "user", content: "Write a two-line shelf card for an aged goat cheese."}
  ]
)
```

The `messages:` argument is an array, and every entry in it is a Ruby hash with two symbol keys: `role:`, here `"user"`, and `content:`, which holds the question. The returned `message` carries Claude's answer in `message.content`.